**Q: I thought Claude Desktop just skips an `allowedWorkspaceFolders` entry when its `%VAR%` isn't set. Why did all of `~/Work` become read-only?**

Claude Desktop v3.6556.1 (2026-10-22) changed the handling of read-only `allowedWorkspaceFolders` entries that contain an unset or unsupported `%VAR%`. On SSH hosts, any `%VAR%` counts. The result depends on where the variable sits:

- Inside the path, the folder holding it turns read-only. For `~/Work/%X%/a`, that folder is `~/Work`.
- At the start of the entry, every allowed folder turns read-only.

One exception remained. Another system's variable, such as `%APPDATA%` on macOS or SSH, is still ignored. Look through your read-only entries for a variable that is unset or unsupported on the affected machine.